Attaching a workspace to a service account and checking which workspaces a service account has are two tasks that share one path in the Claude API. Each needs an `org:admin` OAuth access token, as an Admin API key is not accepted. For the first task, `POST /v1/organizations/service_accounts/{service_account_id}/workspaces` is the Add Workspace To Service Account endpoint. For the second, `GET` on the identical path is List Workspaces For Service Account.